Leading the investment management industry in applying AI to investing, to running the firm and to serving clients is the stated ambition of one of Anthropic's customers. The goal is the firm's own, and it accompanied the news on September 10, 2026 that Claude was expanding across its investment organization. The firm in question is the global investment manager T. Rowe Price.